**How fast was Tribe AI expecting to grow when Anthropic profiled it?**

At the time of Anthropic's customer case study, Tribe AI expected its enterprise business to grow sixfold and its team to grow fivefold that year. These were Tribe's own expectations for the year rather than finished results. The case study credits Claude with helping the company scale while preserving the speed of a much smaller team. Tribe builds AI products and agents for large companies in regulated industries, and CTO Pooja Brown said the challenge that came with scaling was getting the right context to the right person without adding meetings and handoffs.